Claude Sonnet 4.6 and later keep all prior thinking by default, yet a Claude API request to one of them can end up retaining thinking for a single assistant turn. One cause is listing `{"type": "clear_thinking_20251015"}` as a context editing (beta) edit with no `keep` field. In that case any model falls back to `{"type": "thinking_turns", "value": 1}`. Leaving the thinking block clearing strategy out of the request gives the model's own default instead.